**Must the loop reach a perfect score?**

*My understanding was that eval hill-climbing keeps cycling until every case passes. Some of ours may never pass, so would it run forever?*

No, a perfect score is not the stopping condition. In eval hill-climbing (`/claude-api hillclimb`), a Claude-powered app is improved in rounds against a fixed eval. A round has four parts: run the eval, read the failures, change something in the codebase, and run the eval again. The rounds repeat until the score stops moving or the budget runs out. Cases that never pass therefore do not keep the loop alive once the score has plateaued. How many rounds to run and when to stop remain your call as the user.